**Q: Uploads and URL-hosted files, Zoom Scribe fast mode. One code path or two?**

Two. The preferred fix in the Scribe troubleshooting guide of the Zoom plugin (anthropics/knowledge-work-plugins) is to treat uploaded files and URL-based files as separate request paths instead of forcing both through one JSON shape.

The guide recommends one clear model per service boundary. The client uploads the file to your backend as multipart. Your backend's upload proxy then sends `multipart/form-data` to `/aiservices/scribe/transcribe`. When the file is already available at a URL, your backend instead submits a JSON body containing the `file` URL. Keeping each boundary to a single shape avoids the fast-mode request mismatch, which shows up as long-pending browser requests and timeouts or empty upstream replies.